A logistics company wants a script that sets up Claude for its Slack channels, so that an admin doesn't click through the same configuration for every new warehouse team. The developer's first question is whether this can be done in code at all, and on which plan.

The Claude Tag API fits this job. It lets code read and change Claude Tag Bundles, which carry a name, a description and instructions and can be attached to Slack channels or workspaces. Two conditions apply before any code is written. The API is available to Claude Enterprise organizations only, so the logistics company needs to be one. It is also in beta, and its beta header is `experimental-claude-tag-2026-10-21`. The developer should confirm the organization's plan first, then build against the beta with that header value.